**Streaming a thread with AWS credentials**

A developer holding an AWS access key ID, secret access key and session token can stream a Managed Agents thread's events by having curl sign the request with `--aws-sigv4`:

```bash
curl https://aws-external-anthropic.$AWS_REGION.api.aws/v1/sessions/$SESSION_ID/threads/$THREAD_ID/stream \
    -H 'anthropic-version: 2026-10-21' \
    -H 'anthropic-beta: managed-agents-2026-04-01' \
    --aws-sigv4 "aws:amz:$AWS_REGION:aws-external-anthropic" \
    --user "$AWS_ACCESS_KEY_ID:$AWS_SECRET_ACCESS_KEY" \
    -H "x-amz-security-token: $AWS_SESSION_TOKEN" \
    -H "anthropic-workspace-id: $ANTHROPIC_AWS_WORKSPACE_ID"
```

The region appears in both the hostname and the signing string, and the workspace goes in `anthropic-workspace-id`. This is the Claude Platform on AWS form of the beta Stream Session Thread Events call.